Priya runs on-call for a payments team and keeps pasting the same outage checklist into Slack whenever she asks Claude to help with an incident. She also keeps re-explaining which Datadog endpoints answer which questions.

Both belong in Claude Tag skills. A skill is a set of instructions that teaches Claude how to use a specific tool or follow a specific process. Her organization's incident-response runbook is a process, and the Datadog endpoint guide covers a tool, so each fits the definition. A plugin bundles one or more skills together, so Priya could package the two as a single plugin. Claude Tag uses the same skills format as Claude Code, which means she writes them the way Claude Code skills are written.